Kenji's Claude Code plugin reads a toolchain setting from an environment variable he exports in his shell. During testing the plugin acts as if the value were never set.

`claude plugin eval` (Claude Code v2.1.269 or later) withholds most of the shell environment from a run. Only an allowlist and `EVAL_*` variables get through. The allowlist covers basics such as `PATH` and locale, proxy and certificate settings, the variables that select and authenticate the model provider, and most `ANTHROPIC_*` and `CLAUDE_CODE_*` configuration.

To pass his setting, Kenji exports it under an `EVAL_` name and has the plugin read that name:

```bash
export EVAL_TOOLCHAIN=stable
```

He can also set it for one case through the `env` field in the `prompt.md` frontmatter. Keys there must match `EVAL_[A-Z0-9_]*`, and any other key fails the run.